A changelog can be turned into notes that people can read by an agent that first reads the log and then writes the notes. For this job the Agent SDK workshop (anthropics/agent-sdk-workshop) points to the `code` and `knowledge` tool categories in its existing library, along with two sub-agents, `summarizer` and `writer`. The idea appears in the workshop as Release notes writer.